**List project attachments: request and pagination**

List project attachments is the Compliance API endpoint at `GET https://api.anthropic.com/v1/compliance/apps/projects/{project_id}/attachments`. Claude Enterprise organizations call it with a Compliance Access Key in `x-api-key` and with `anthropic-version: 2026-10-21`. This cURL request returns one page:

```bash
curl --fail-with-body -sS -G \
  "https://api.anthropic.com/v1/compliance/apps/projects/claude_proj_01KGp4eZNug9ri4kE35RSppq/attachments" \
  -H "x-api-key: $ANTHROPIC_COMPLIANCE_ACCESS_KEY" \
  -H "anthropic-version: 2026-10-21"
```

For the following page, send the response's `next_page` token as the `page` query parameter. Repeat until `has_more` is `false`.